Concrete improvement proposals are the end point of a CLAUDE.md audit, and five steps come before them. The work begins with a complete read of the file, followed by a comparison against the real codebase. Each rubric criterion is then scored, the scores are totaled and a grade is assigned, and the specific issues found are listed. This six-step sequence is the assessment process laid out in `quality-criteria.md` for claude-md-improver, a skill in the CLAUDE.md Management plugin.